Getting the CLA check to pass on a first pull request to Claude for Financial Advisors takes a single reply. The contributor answers `I have read the CLA Document and I hereby sign the CLA`, and later pull requests need no repeat, since this is done only once. The prompt for that reply is a comment that links to CLA.md and asks the contributor to confirm, posted in the anthropics/claude-for-financial-advisors repository by the CLA Assistant bot.